Four rules keep Claude Opus 5 from over-using subagents (helper agents) in a harness that supports them. Hand off only large tasks that are "genuinely independent and parallelizable," with a wide multi-file investigation as the example. Keep any work that takes just "a handful of tool calls." Never launch a subagent to verify or double-check the model's own work. Prefer one subagent over several when one suffices, and "keep spawn counts low." Written into the prompt, these rules make up a delegation instruction for Claude Opus 5.